The night before a school trip, a teacher notices that the permission slip PDF shows last year's date and misspells the museum's name. Her usual fix is to turn the file into a Word document, correct it and export it back to PDF, and she would like a shorter route.

The PDF.net plugin for Claude edits PDFs in place, which means the changes are made in the PDF itself. Its listing in the Claude marketplace names changing text, fixing dates and filling forms as examples, and describes the approach as "no Word roundtrip." With the plugin added, the teacher can ask in the chat for the date to be fixed and the museum's name corrected. The file doesn't have to be converted to Word and back.